The appointment confirmation template in the `client-letter` skill (legal-clinic plugin, Anthropic's anthropics/claude-for-legal repository) confirms a client's meeting with the clinic. It has fields for the date, the time, the place or phone number, the student the client will meet, and documents to bring. An excerpt:

```markdown
**Date:** [date]
**Time:** [time]
**Where:** [address / room / or "by phone at [number]"]
**With:** [student name]
```

The letter asks a client who needs to reschedule to call the clinic at least 24 hours before.